**Archiving a session on a self-hosted Claude Managed Agents server**

Archiving is irreversible. An archived session can lose `/workspace` at the stack's next check, and that check can come at once. The order of work is therefore to follow all the steps for stopping the sandbox, copy the files, and then archive. Permissions matter too: with the built-in roles, only an administrator can archive a session during a pause that an administrator set.